**Inline text or file on disk for skill files in Terraform? And can one block use both?**

Choose one per file, because a block can't have both. The Anthropic Terraform provider's `anthropic_skill` resource publishes a folder of files as a skill, with one `file` block per file. Each block sets `path`, which is where the file sits inside the skill, plus exactly one of two arguments. `source` points to a file on disk and accepts binary files. `content` holds text written directly in the configuration. Different blocks can make different choices:

```hcl
file {
  path   = "my-skill/SKILL.md"
  source = "skills/my-skill/SKILL.md"
}

file {
  path    = "my-skill/notes.txt"
  content = "Use short headings."
}
```

Terraform state stores `content` text in full, while a `source` file is stored only as a hash.